Only the last response reaches your code when a Claude SDK or the `ant` CLI uploads to the Plugins API with default settings, yet as many as three attempts may have gone out. An earlier attempt could have stored the files. After a closing `429` or a `409` lacking an `error_code`, verify before uploading again. CLI users cannot switch this behavior off. SDK users can, by giving the client a `0` for `max_retries` (TypeScript and PHP: `maxRetries`; Java: `.maxRetries()`; C#: `MaxRetries`; Go: `option.WithMaxRetries()`).